# How to let Claude Code renew a launcher's gateway token in Claude Desktop on macOS

A corporate launcher is a program that an organization uses to start Claude Code. When Claude Desktop on 3P starts Code sessions through one, the launcher supplies the credential, such as a gateway token. After that token expires, replies fail until the user selects **Try again**. Claude Code can fetch a new token by itself on macOS, provided that Claude Desktop is version 18.35363.0 or later and the gateway's address uses HTTPS.

1. **Export the switch in the launcher.**

```sh
export CLAUDE_CODE_LAUNCHER_RUNS_API_KEY_HELPER=1
```

2. **Name a token command.** In the device's Claude Code managed settings, set `apiKeyHelper` to the command's full path. The command must print a fresh token and nothing else, and it must never prompt.

3. **Lock the files.** Only root may be able to change the command's file, the settings file, and the folders that hold them.

Two more steps apply if the launcher starts Claude Code inside the organization's own sandbox, such as a `sandbox-exec` profile.

4. **Let the sandbox run the token command.** On top of Apple's `bsd.sb` profile and `process-fork`, allow at least running and reading your `apiKeyHelper` command, the engine that Claude Desktop passes to the launcher (a path under `~/Library/Application Support/Claude-3p/claude-code/`), `/bin/sh`, `/bin/bash` (`/bin/sh` runs it), `/usr/bin/plutil`, the user's login shell, and the programs that users' commands need, such as `git`. Give each one by its resolved path.

5. **Pass certificates as files.** Export `CLAUDE_CODE_CLIENT_CERT` and `CLAUDE_CODE_CLIENT_KEY` if the gateway asks for a client certificate, and `NODE_EXTRA_CA_CERTS` if the gateway's certificate authority is your organization's own. Commands that Claude runs can read these files, so use a client certificate for that device or user alone.